**Q: Managed Agents on AWS for commerce-agents: any route at all?**

Yes, but it is not Bedrock. According to the deployment guide in Anthropic's commerce-agents repository, Managed Agents has no Bedrock variant because it runs on Anthropic-operated infrastructure. On AWS it is available through Claude Platform on AWS, which serves the same `/v1` endpoints with AWS authentication, an `anthropic-workspace-id` header, and first-party model ids.

The catch is the repository's deploy script, which sends neither the AWS authentication nor the `anthropic-workspace-id` header. For that route, the guide says to follow the platform guide for Claude Platform on AWS.